**`ValueError` for invalid skill names in the Python Agent SDK**

`ValueError` is the exception that the Python Claude Agent SDK, version 0.2.129 and later, raises when an entry in the `skills` list is invalid. The list controls which Agent Skills Claude can invoke, and the exception message states the rule the entry broke. Releases before 0.2.129 didn't run this check. Passing these options to `query()`:

```python
from claude_agent_sdk import ClaudeAgentOptions

options = ClaudeAgentOptions(skills=["docs:*"])
```

raises:

```text
ValueError: Invalid skill name 'docs:*': wildcard-suffix names are not allowed; list each skill by its exact name.
```